**Q: Once I tell Claude which CRM is our book of record during prospect intake, it saves that preference for me, correct? This is the Claude for Financial Advisors plugin.**

No, you save it yourself. After you name the CRM, the prospect-intake skill has Claude offer a way to avoid being asked again at the next intake. You paste this line, with your CRM's name filled in, into **Settings → General → Instructions for Claude**:

```
For new prospects, treat [CRM] as the book of record. Don't ask me to choose again.
```

The skill notes that Claude can't write those settings, so it must never offer to save the choice itself or say that it has. The offer opens the reply that takes your answer, before Claude's first call to the CRM you named.